A verification failure is the correct classification for a checkpoint of the Access Transparency log (beta, Compliance API) that does not pass the signature check. A checkpoint is the short signed statement that commits to every entry in your organization's log so far. Report such a failure to your Anthropic account representative or to Anthropic support at https://support.claude.com. This rule applies to every signing key.